Revenue divided by total assets gives Asset Turnover, and total debt divided by shareholders' equity gives the Debt/Equity ratio. In formula form these read `Asset Turnover = Revenue / Total Assets` and `Debt/Equity = Total Debt / Shareholders' Equity`. Claude is given both definitions by the comps-analysis skill for comparable company analysis, which sits in the market-researcher plugin of the anthropics/financial-services repository and lists them among its common ratio formulas.